A team maintaining an open-source charting library has a GitHub Actions job that calls the Claude API to draft changelog entries. The job reads a permanent API key from a stored secret, and someone has to remember to replace it by hand every few months.

Workload Identity Federation, launched on May 4, 2026, removes the need for that key. A workload authenticates to the Claude API with short-lived OIDC (OpenID Connect) tokens issued by your own identity provider, in place of a long-lived static API key. GitHub Actions is a supported provider, along with AWS IAM, Google Cloud, Kubernetes, Microsoft Entra ID, Okta, SPIFFE and more.

Setup happens in the Claude Console, where the team configures issuers and federation rules. After that, the Claude SDK exchanges and refreshes tokens automatically, so the job needs no renewal code of its own.